**Five minutes or 30 minutes: how long an MCP tool can stay silent**

Five minutes of silence is all that Claude Code allows by default from a tool whose MCP server it reaches at a URL over HTTP. Thirty minutes is the default allowance when the server is on your own computer and the connection uses stdio. Silence here means the tool has sent no progress update, a short message about how far along it is, and no result. The connection type selects the value, and both values are defaults for Claude Code's idle timeout.